**Questions and answers: the Pasal.id session and language at Code w/ Claude 2026 Tokyo**

*Which session covered an Indonesian legal platform?*
That was the talk by Pasal.id's Ilham Firdausi Putra, listed under the title "How I built a legal platform for 280 million people at the Claude Code Hackathon."

*How far did the platform get?*
By the account in the session's description, the project began as an idea at the Claude Code Hackathon and reached 1M+ structured articles. The description adds that the platform, which was built with Claude Code, was covered by the national press.

*What languages were sessions given in?*
Most sessions at Code w/ Claude 2026 Tokyo ran in English and some ran in Japanese. The Japanese ones carried a mark on the agenda, as Yuta Hayashi's "How to integrate Claude into your daily life" did. Putra's listing had no such mark.

*What help was there for someone who spoke only one of the two languages?*
Live simultaneous interpretation was offered throughout the event, from English into Japanese and from Japanese into English.

*What about office hours?*
English was the language of office hours. They ran all day alongside the demos, and attendees were asked to sign up for them ahead of time, whereas demos were open for dropping by between sessions.